**Isn't Research in Claude just one web search with a longer write-up at the end?**

No. Research is an agentic feature, meaning Claude directs the work itself. It conducts multiple searches that build on each other, and it decides exactly what to investigate next as it goes. Claude also looks at different angles of your question automatically and works through the open questions systematically, so you don't have to script each follow-up search yourself. Web search is still part of the picture, since it must be turned on for Research to work. The feature is offered on paid plans (Pro, Max, Team, or Enterprise) in Claude on the web, Claude Desktop, and Claude Mobile.